Saving code execution output files from the Claude API to disk is a stream copy in Go: create a local file, run `io.Copy(out, file.Body)`, and close both ends afterward. Here `file` is a standard `*http.Response`, which the Anthropic Go SDK returns when the `FileID` from a tool result block is passed to `client.Files.Download`.

```go
for _, id := range fileIDs {
    file, err := client.Files.Download(ctx, id, anthropic.FileDownloadParams{})
    if err != nil {
        log.Fatal(err)
    }
    out, err := os.Create(id)
    if err != nil {
        log.Fatal(err)
    }
    if _, err := io.Copy(out, file.Body); err != nil {
        log.Fatal(err)
    }
    file.Body.Close()
    if err := out.Close(); err != nil {
        log.Fatal(err)
    }
}
```